**Isolating everything that Claude's JavaScript does**

Someone who wants Claude's generated JavaScript isolated together with its file access, web requests, and MCP tool calls can't get that from the Claude Code sandbox alone. In Code Mode, the experimental feature where Claude scripts its tool calls in JavaScript, the script and those three kinds of calls execute outside the sandbox, and only the shell commands it launches fall under sandbox settings. The way to contain the rest is to put Claude Code itself inside a container or a virtual machine.